An agricultural co-op runs two MCP servers on its own network. The grain-price server uses Streamable HTTP but answers anyone who calls it. The equipment-booking server requires OAuth but uses a different transport. The co-op's developer wants Claude in claude.ai to use both.

An MCP tunnel in Claude Enterprise is the route: the tunnel stack runs on a Linux host, and the servers are added as connectors. Neither server qualifies yet, because every MCP server reached through the tunnel must meet three conditions:

- It uses the Streamable HTTP transport.
- It requires OAuth.
- It fits the limits for MCP servers.

The grain-price server has to start requiring OAuth, and the equipment-booking server has to move to Streamable HTTP. The developer also checks each one against the limits for MCP servers as part of the prerequisites.